**`thinking-binding-controls-2026-08-01` is built into the probe**

`thinking-binding-controls-2026-08-01` is the beta value that `drop_block_probe.py` attaches to all of its requests. The Python probe tests preserved thinking, the check that ties `thinking` blocks to their conversation on models such as Claude Mythos 5.2. Because the value is always present, the bare command is enough on the Claude API. Any other beta that production requests carry is added with `--beta`:

```text
python3 shared/preserved-thinking-migration/drop_block_probe.py --self-test --model <the target model id> --yes --beta <value>
```